`associationCategory` is a field in the HubSpot CRM v4 associations API that says what kind of association type a link between records uses. Its value is `HUBSPOT_DEFINED` for built-in types and `USER_DEFINED` for custom labels. As the HubSpot plugin's API reference in `anthropics/claude-tag-plugins` documents, custom labels are managed on one path: `POST` creates a label, `PUT` renames one and `DELETE` deletes one.

```
POST   /crm/v4/associations/{from}/{to}/labels
PUT    /crm/v4/associations/{from}/{to}/labels
DELETE /crm/v4/associations/{from}/{to}/labels
```